Questions about the national debt, federal spending, inflation, housing or unemployment can be put to Claude together with government data that USAFacts organizes and maintains. These five subjects are the sample topics named in the Claude marketplace for a connector that brings that data to Claude. Its name is the USAFacts Government Data Connector.